After a Claude Managed Agents session finishes in a self-hosted sandbox, its transcript does not disappear on its own; it remains until you delete it, since sessions are stateful resources. Tool inputs and outputs also pass to Anthropic's side even though your worker runs the tools. The retention status for this beta feature is "not eligible" for zero data retention (ZDR), with a single exception for self-hosted Managed Agents under Legacy ZDR.